Dana, a travel agent, asked a chat assistant in autumn 2025 to open a booking site through a browser automation tool and then click the next link. On the second step, the page it had opened was gone.

The Model Context Protocol (MCP) proposal SEP-2567 (created 2026-03-11, Final) cites this symptom. In September 2025 the author of the Playwright MCP server reported, in issue microsoft/playwright-mcp#1045, that both ChatGPT and Claude.ai closed the MCP session after each tool call, which dropped the browser state. By the time of the proposal, Claude.ai had recently stopped creating a session per call.

The pattern SEP-2567 describes for a server author is an explicit state handle. A `create_browser()` tool returns a `browser_id`, and the model passes that ID on later calls, so the browser is found by its ID and is not bound to a session.